The private key behind agent identity tokens on self-hosted Claude Managed Agents can be kept in a file or out of files altogether. Keeping it out of files means the `kms_key` setting for Google Cloud KMS or AWS KMS, or the `key_secret` setting for your secret manager. For the file route, go to the top of the extracted archive and generate RSA with 2048 bits:

```bash
mkdir -m 700 agent-identity
openssl genpkey -algorithm RSA -pkeyopt rsa_keygen_bits:2048 -out agent-identity/signing-key.pem
```

The file produced is `agent-identity/signing-key.pem`. Generating and publishing again may replace it, and verifying MCP servers then reject your tokens.